A library's reading-recommendation assistant sends its Claude API requests through a small internal service that pretty-prints the body and sorts keys alphabetically. The developer has started writing code to preserve the original bytes, fearing that Claude Sonnet 5.6 will reject the earlier reasoning.

Byte preservation isn't needed. On models with preserved thinking, such as Claude Sonnet 5.6, the prefix check verifies that `system`, `tools`, and earlier messages haven't changed since each thinking block was produced. The API parses the JSON first and compares the parsed result, so indentation and key order play no part. These two messages are the same to the check:

```json
{"role": "user", "content": "Suggest a short mystery novel."}
```

```json
{
  "content": "Suggest a short mystery novel.",
  "role": "user"
}
```

Content edits are different. If the service altered one word of a tool description or moved an earlier message, the check would fail.